**How to Start a Diligence Checklist with dd-checklist**

The dd-checklist skill, part of the private-equity plugin in Anthropic's anthropics/financial-services repository, is meant for kicking off due diligence, organizing a data room review or tracking outstanding items.

**1. Use a trigger phrase.** The skill triggers on "dd checklist", "due diligence tracker", "diligence request list", "what do we still need" or "data room review".

**2. Have the scoping answers ready.** The first step of the workflow tells Claude to ask you about five things:

- *Target company.* Give its name, sector and business model.
- *Deal type.* Say whether it is a platform acquisition, add-on, growth equity, recap or carve-out.
- *Deal size and complexity.* This answer determines how deep the diligence goes.
- *Key concerns.* Name any known issues to prioritize, such as customer concentration, regulatory matters or environmental matters.
- *Timeline.* State when the LOI (letter of intent) or the close is targeted.

**3. Know what the output contains.** By default the skill calls for an Excel workbook with one tab for each workstream, a workstream being a subject area such as Financial or Legal. It also calls for a summary dashboard that shows % complete by workstream, the outstanding items and the red flags, and for a weekly status update format that the deal team can use.

**4. Review the result.** According to the repository's README, its agents draft work product for a qualified professional to review, and you are responsible for verifying outputs.